**I'm new to Claude Managed Agents and just turned on subagents. When my agent starts a session thread, what is actually running in there? Does it have to be something I built ahead of time?**

It doesn't have to be. When a Claude Managed Agents agent has subagents enabled, each session thread that it spawns runs one of two kinds of agent. The first is a predefined agent, meaning a saved agent that is listed in the `predefined_agents` field of the subagents configuration. The second is an inline agent, which the spawning agent defines itself at the moment it spawns the thread. An inline agent is not saved. Only the predefined kind needs to exist beforehand.